An engineer at a small veterinary clinic runs a scheduling helper on Claude through Vertex AI. During the morning rush, replies reuse the stored instructions. After a long lunch gap, the first reply reports that it wrote those instructions afresh, although nobody edited them.

The explanation is the lifetime of the prompt cache. Prompt caching lets Claude store processed content on a first request so that later identical requests can read it. The Claude Academy course "Claude with Google Cloud's Vertex AI" states that this cache lives for 5 minutes, so an entry from before lunch is no longer there to read.

The engineer can confirm this in the response's usage field. `cache_read_input_tokens` appears when content was read from the cache, and `cache_creation_input_tokens` shows how many tokens Claude wrote to it.